**Q: I want to tell Claude something like "keep this one answer short" and have it apply to one turn only. Do I delete the instruction from the history afterward?**

Leave it in place and use a turn-scoped system message, which entered beta on September 1, 2026. Send the `mid-conversation-system-clear-at-2026-08-21` beta header and add this field to a mid-conversation `role: "system"` message:

```json
"clear_at": "next_user_message"
```

The message renders for the current turn only. After that it stays in the history and costs no tokens. Reminders sent this way don't accumulate across turns, and they don't invalidate the prompt cache or later thinking blocks, so there is nothing for you to clean up.